Changing environment variables or compute plans on Render infrastructure is work that an AI app or agent can take on from a natural-language request. The tool named `update_environment_variables` covers the first of these, and both kinds of update stay within the user's chosen workspace. These abilities belong to Render's official MCP server, which the Claude marketplace lists as the Render connector.